**`anthropic-verify`, statement by statement**

`anthropic-verify` holds nine statements for "Test setup" and later checks in the Amazon S3 Terraform setup file (a review copy) for Enterprise Frontier Safeguards (EFS). Four have no comment attached:

- `ProbeUnderVerifyPrefix`
- `ListVerifyVersions`
- `ReadBucketConfiguration`
- `EncryptAndDecryptThroughS3`

Five are commented as calls that Anthropic did not make when the file was written, granted so that a later use needs no update:

- `ReadInventoryManifests`
- `ListInventoryReports`
- `ReadBucketTags`
- `ReadIntelligentTieringConfiguration`
- `DescribeBucketKey`